Researching the law, reviewing contracts, carrying out due diligence, and drafting documents are four kinds of legal work that one Claude Marketplace listing names as things its users can do. The listing belongs to Legora, the Claude-powered legal work platform, which labels the four items "Legal research," "Contract review," "Due diligence," and "Drafting."